**Q: I've defined a response format for my Claude API app with background, analysis and then the recommendation. Does the order of those parts make any difference to how fast it feels?**

It can. Claude produces a response token by token, so whatever you place at the top of the format is written first. Put the part the user acts on at the start, and the earliest tokens are already useful. In your layout the recommendation is probably what people act on, yet it currently sits behind two other parts. Move it to the front and let background and analysis follow. As with any change to an output shape, validate the reordered format on your eval.